If users in a Claude for government organization find their requests refused because the billing account is out of credits or the organization has hit a spend cap, they are on a type of seat tier that is funded by those credits. That type is the self-managed tier, which the organization creates on its own. Placing people on one while the organization's billing account is empty leads to refusals, so the credits should be there first.